**400 error after switching to Claude Haiku 5.5. My continuation code worked before.**

*I've been extending truncated replies by appending the partial text as the last assistant message. Fine on `claude-haiku-4-5`. I figured any Haiku would take it. Is this a bug?*

The 400 is expected. On the Claude API, every current model rejects a request that ends with an assistant message: Claude Opus 5.5, Claude Sonnet 5.5, Claude Fable 5.1 and Claude Haiku 5.5 all return a 400 error. The technique you describe is called assistant prefill, and only the legacy Claude Haiku 4.5 accepts it, so moving to another current model will not help.

For a reply cut off by `max_tokens` on a current model, add a new user turn such as "Continue exactly where you left off." Raising `max_tokens` is also an option, since current models accept up to 128K output tokens.